**Q: I bounce between SDK code, `ant` commands, and raw cURL. After signing in with the CLI, which of those need extra wiring?**

Only cURL. The Claude SDKs and the `ant` CLI locate the stored access token themselves. An SDK client created with no arguments uses it, and in Java you get the same result with `fromEnv()`.

For cURL, add this header to every request:

```bash
-H "Authorization: Bearer $(ant auth print-credentials --access-token)"
```

Watch for competing credentials on the SDK and CLI side. If `ANTHROPIC_API_KEY` is set, they use it and don't look for your CLI sign-in, and a credential that your code passes to the SDK comes before that variable.